Mistakes in running paid ads cost a small business owner real money, so Anthropic wrote down the ways an ad budget gets wasted and built tight gates around executing changes. That catalog of failure modes is the file `gotchas.md`, kept under `small-business/skills/ad-manager/reference/` in the anthropics/knowledge-work-plugins repository on GitHub. It supports ad-manager, one of the skills in Anthropic's Small Business plugin.